**Giving a service account a role in a workspace**

When a service account needs membership in a workspace with a particular role, the request can be addressed from the service account. Put the account's ID in the URL as `service_account_id`, send the desired `workspace_role` along with the workspace's ID in the body, and POST to `/v1/organizations/service_accounts/{service_account_id}/workspaces`. This beta organization method of the Claude API is named Add Workspace To Service Account. It authenticates only with an `org:admin` OAuth access token.